Ticket notes at a bicycle-repair marketplace keep getting marked complete while the quote is half written. The developer's rule is that a job counts as finished whenever the assistant stops working.

That rule is too broad for Claude Managed Agents, because a session shows the same `idle` status in several situations:

- It is waiting for a `user.message` to continue.
- It is blocked awaiting a `user.tool_confirmation` or a `user.custom_tool_result`.
- It is paused because the session budget cap was reached.

The `stop_reason` attached to the status gives more information about why the agent stopped. `requires_action` marks a session waiting on the client, and `budget_reached` marks one paused at its budget. The fix is to branch on `stop_reason`: send the awaited confirmation or tool result in the first case, flag the budget pause in the second, and mark neither one complete.